**Q: Anthropic approved our customer for Enterprise Frontier Safeguards, but `human_review_exemption` still reads `inactive`. Safe to carry on anyway?**

Hold off. When `programs.efs.status` on the user profile is `active`, Anthropic has approved the customer for Enterprise Frontier Safeguards (EFS), and that is only part of the condition for continuing. Two features also have to be `active`: `storage` and `human_review_exemption`. With one of them `inactive`, you aren't there yet.

Retrieve the user profile again with `GET /v1/user_profiles/{id}` and check both features. Once the status and the two features all read `active`, move on with onboarding. If either feature stays `inactive`, treat it as a problem to troubleshoot and follow the fix for a feature that stays inactive.